**Finding the kit lessons again**

A high school librarian who runs after-school workshops for staff read the opening of an AI training course weeks ago. Now she needs the material on slides and the workbook, and she cannot remember where the introductory part ends and the kit begins.

Her course is "AI Fluency for pK-12 Train the Trainer" on Claude Academy (academy.claude.com), where pK-12 stands for pre-kindergarten through grade 12. Its outline has two parts. "Welcome" contains a single lesson, "Introduction: From learner to trainer". The second part, "pK-12 Train the Trainer Kit", contains the other three: "How to use the kit", "Deck and facilitator guide" and "Learner workbook".

Having finished the introduction, she has covered everything in "Welcome". The deck and the workbook lessons both sit under "pK-12 Train the Trainer Kit", after "How to use the kit", which opens that part.